After a Zoom call is refused, how long should the program wait? A junior developer at a recruiting firm asks this while fixing an interview-scheduling sync that retries blindly.

The refusal itself carries the answer, according to the rate-limits reference in the Zoom Plugin, a partner-built Claude plugin in Anthropic's knowledge-work-plugins repository. When a per-second or per-minute limit is hit, the HTTP 429 Too Many Requests response includes `X-RateLimit-Reset`, a Unix timestamp of when the limit resets. When a daily limit is hit, it includes `Retry-After`, an ISO8601 datetime of when the request can be retried. The reference's per-second example shows:

```
X-RateLimit-Reset: 1705312800
```

Its daily example shows:

```
Retry-After: 2025-01-20T00:00:00Z
```

The two headers use different formats, so the developer's code must read the first as a Unix timestamp and parse the second as a date and time.